Customers can start 30 or 40 jobs at once and have the platform send them to the right person for approvals, according to Notion product manager Eric Liu. A Claude session is invoked whenever a task is moved to "ready to start," and Claude draws its context from product requirements documents, API docs, the design system and connected pages. The mechanism he was describing is a task board that serves as an orchestrator, which Notion built on Anthropic's Claude Managed Agents.